`@ArraySchema` and `@Schema` each need an import from Swagger Core (OpenAPI 3) before they can constrain a structured outputs class in the Claude Java SDK:

```java
import io.swagger.v3.oas.annotations.media.ArraySchema;
import io.swagger.v3.oas.annotations.media.Schema;

static class Article {

    @ArraySchema(minItems = 1)
    public List<String> authors;

    public String title;

    @Schema(format = "date")
    public String publicationDate;

    public int pageCount;
}
```

In this class `authors` receives a minimum of one item and `publicationDate` receives the `date` format. `title` and `pageCount` carry no extra constraint.